A QA lead launches Claude Code sometimes plainly and sometimes as a named agent called `reviewer`. He wants the review checklist loaded only in the second case, and so far he has been exporting a shell variable by hand to tell his script which launch it is.

Claude Code already passes that information. A `SessionStart` hook, the handler that runs when a session starts or resumes, receives an optional `agent_type` field in its JSON input. The field holds the agent name and is present when Claude Code is started with `claude --agent <name>`.

```bash
claude --agent reviewer
```

With that launch, the hook's input includes:

```json
{
  "hook_event_name": "SessionStart",
  "source": "startup",
  "agent_type": "reviewer"
}
```

His script checks whether `agent_type` exists and equals `reviewer`, then returns the checklist as `additionalContext`.